**Q: We rarely get a workflow right on the first pass. I assume that with the Pega Blueprint connector I can keep talking to Claude, change my mind about the stages or the data, and have the design produced again. Is that how it works?**

That is how it works. The Pega Blueprint listing in the Claude marketplace ties this to the way designs are generated: because generation happens through a single tool call, Claude can iterate with you in dialogue and regenerate the application design as the conversation evolves. The listing gives three kinds of revision as examples, namely refining stages, expanding data models, and reframing the workflow.